**Comparison: root-absolute and relative API calls in a proxied Zoom RTMS app**

Zoom Realtime Media Streams (RTMS) covers 5 data types, which the RTMS quickstart in the Zoom plugin of Anthropic's knowledge-work-plugins repository lists as audio, video, transcript, chat and screen share. The same quickstart says what to do when an RTMS app is deployed behind nginx with a path prefix such as `/my-app/`. One of its three rules is that API calls must use relative paths. The other two are that the Socket.IO path must match the nginx config and that nginx must proxy the WebSocket location.

The quickstart rejects the root-absolute call `fetch('/api/sessions')`, whose path starts at the site root and carries no prefix. It uses this form instead:

```javascript
const basePath = window.location.pathname.replace(/\/$/, '');
fetch(`${basePath}/api/sessions`);  // NOT fetch('/api/sessions')
```

The regular expression `/\/$/` matches a slash at the end of the pathname, and `replace` strips it, so `basePath` can be joined to `/api/sessions` without a doubled slash.

| Page pathname | `basePath` | Path from the `basePath` call | Path from `fetch('/api/sessions')` |
|---|---|---|---|
| `/my-app/` | `/my-app` | `/my-app/api/sessions` | `/api/sessions` |
| `/my-app` | `/my-app` | `/my-app/api/sessions` | `/api/sessions` |
| `/` | empty string | `/api/sessions` | `/api/sessions` |

At the root, the two forms request the same path. Under the prefix they differ, and only the `basePath` form keeps `/my-app` in the request.